A researcher's Ruby script streams long answers from Claude and should process each part of a reply as soon as that part is complete, without waiting for the end of the message. She tried guessing the boundaries from pauses in the output, and the guesses were unreliable.

The Anthropic Ruby SDK signals those boundaries with `Anthropic::Streaming::ContentBlockStopEvent`. A content block is one part of a message's content, such as a `text` block. On a `MessageStream` returned by `client.messages.stream`, the event is yielded when a full `ContentBlock` object has been accumulated, and the block is available as `event.content_block`.

```ruby
stream.each do |event|
  case event
  when Anthropic::Streaming::ContentBlockStopEvent
    print("\n\ncontent block finished accumulating #{event.content_block}")
  end
end
```

She replaces the `print` call with her own processing. For the whole message, `MessageStopEvent` provides `event.message`.